**A plugin zip downloads but won't install**

A zip can download successfully in Claude Code and still fail at install because of what it contains. That happens if it holds more than 100,000 files and directories, includes a single file over 512 MiB uncompressed, expands beyond 1 GiB in total, or has uncompressed content more than 50 times the zip's own size. Crossing one threshold is enough. These are the extraction limits for marketplace plugins with an `archive` source.